Fatima administers her company's Okta tenant. The platform team tells her that their new sign-in endpoint for Claude Code goes live tomorrow and asks whether anything remains on her side. She registered the application before the final hostname was chosen.

One step is left. Claude apps gateway signs developers in through an OpenID Connect (OIDC) identity provider, and before the first sign-in the OAuth client's authorized redirect URI must be updated to `<public_url>/oauth/callback`. The `<public_url>` part is the value of `listen.public_url` in the gateway's `gateway.yaml`. With the hostname from Anthropic's worked AWS example, which is not a supported production deployment, the URI is:

```
https://claude-gateway.internal.example.com/oauth/callback
```

Fatima asks the team for their exact `public_url` and appends `/oauth/callback`. Okta is only the example provider, and any OIDC-compliant one works with the gateway.